Working with Claude's Files API from C# involves two names in Anthropic's official C# SDK, one for the calls and one for the types. Operations are reached through the `Files` member of the SDK client, written `client.Files`. The types belonging to that API are imported from their own namespace, which is `Anthropic.Models.Files`:

```csharp
using Anthropic.Models.Files; // types used with client.Files
```